# Worked example: an iOS developer's Code session in Claude Desktop

Mara builds an iPhone app on a Mac with macOS 15 and Xcode. Her company runs a third-party (3P) deployment of Claude Desktop and installed v19.9903.0, then v19.9903.1, both dated 2026-12-10.

**Before the update.** Her administrator inspected the `com.anthropic.claudecode` profile, because v19.9903.0 made Claude Code on macOS apply settings under `Settings` in it. A `cleanupPeriodDays` value there permanently deletes older Code conversations, so the administrator removed it first.

**The simulator.** The administrator turned on `iosSimulatorEnabled`, a 3P setting added in v19.9903.0 and off by default. It showed the iOS Simulator in Code, which requires macOS 15 or later with Xcode. Claude's simulator tools run outside Code's sandbox.

**A mistaken `/clear`.** Mara cleared her session, quit the app, and wanted the messages back. Undo clear, added with Redo clear in v19.9903.0, restored the messages from before the `/clear` even after the restart.

**Halting background work.** While background agents were using her apps, a Stop button appeared. That button came with v19.9903.1, which also made Stop in Code sessions end background agents' use of her apps.

**After the merge.** Her worktree held untracked notes. In 3P deployments from v19.9903.0, once a session's pull request merged, archiving by Auto-archive or by Claude deleted untracked worktree files in more cases. She moved the notes out of the worktree; committing them would also have kept them.